**Uneven AI adoption in sales teams**

When Anthropic talks with revenue leaders, it says, it hears a consistent set of complaints about AI. Half of the team hardly uses the AI already available to it. The top sellers create skills and prompts, yet nobody else uses them. Leadership cannot see usage or spend. Anthropic reported these challenges on September 15, 2026, when it published "Building an AI-native revenue organization," its guide for revenue leaders on rolling Claude out across a sales organization. The guide is filed under Claude Cowork and covers setup decisions, a rollout plan in three phases and a framework for measuring return on investment.

Meanwhile, the routine of call preparation continues. Ahead of every call, sellers pull account context from several places: the CRM (customer relationship management system), email, call recordings and Slack. By Anthropic's account, a fifteen-minute conversation can take thirty minutes of prep.

Cyera, one of the companies Anthropic cites, contrasts with the first two complaints. As of the September 2026 article, 88% of its roughly 1,500 employees used Claude weekly. The best work of its top performers had been used to build a skill, and the company's BDRs (business development representatives) drafted their outreach with it. Anthropic described the effect as an improvement in quality as much as a saving of time.